`configs`, the per-tool override list of the Claude Managed Agents toolset `agent_toolset_20260401`, is built differently depending on the SDK language. In Python, TypeScript and Ruby, a dict or hash containing just `name`, `enabled` and `permission_policy` works unchanged. In Go, Java, C# and PHP, `configs` is a union, so every entry is constructed from that tool's own type, such as `BetaManagedAgentsWebFetchToolConfigParams`. Code written for an SDK in which all tools shared one config type has to change how it creates entries.